A fitness startup's engineer, Tomás, wants each camera frame from an instructor delivered to his own code, and he also wants to know when the instructor's camera goes off.

With the Zoom Video SDK for Linux, as described in the Zoom plugin in anthropics/knowledge-work-plugins, he writes a delegate, an object whose methods the SDK calls back. He subclasses `IZoomVideoSDKRawDataPipeDelegate` and overrides two methods: `onRawDataFrameReceived` receives each YUV420 frame, and `onRawDataStatusChanged` reports video on or off. He then subscribes the instructor's video pipe, passing a resolution and the delegate:

```cpp
IZoomVideoSDKRawDataPipe* videoPipe = user->GetVideoPipe();

class VideoDelegate : public IZoomVideoSDKRawDataPipeDelegate {
    void onRawDataFrameReceived(YUVRawDataI420* data) override {
        // Process YUV420 frame
    }
    void onRawDataStatusChanged(RawDataStatus status) override {
        // Video on/off
    }
};

videoPipe->subscribe(ZoomVideoSDKResolution_720P, new VideoDelegate());
```

When the class ends and he no longer needs frames, he calls `videoPipe->unSubscribe()`, with a capital S in the name.